If a sandboxed command in a `claude -p` run touches a path that needs approval, Claude Code blocks it without asking. Entries delivered through the Enterprise Admin Console or parent settings behave the same way: access is refused and no permission prompt is shown. These are among the no-prompt cases for `sandbox.filesystem.ask`, the path-approval setting that requires Claude Code v2.1.354 or later.